A math-tutoring service gave Claude Haiku 4.5 a fixed allowance of 8,000 tokens to reason before answering. The developer changed the model ID to `claude-haiku-5-5`, and every Messages API call now fails with a 400 error.

The failing part is `"thinking": { "type": "enabled", "budget_tokens": 8000 }`. Claude Haiku 4.5 accepts that form, but Claude Haiku 5.5 rejects `{"type": "enabled", "budget_tokens": N}`. Thinking, the reasoning that the model does before it replies, is configured differently on the newer model. It uses adaptive thinking, and the `output_config.effort` setting takes over from the token budget in deciding how much the model thinks.

The working JSON request body looks like this:

```json
{
  "model": "claude-haiku-5-5",
  "max_tokens": 16000,
  "thinking": { "type": "adaptive" },
  "output_config": { "effort": "medium" },
  "messages": [{ "role": "user", "content": "..." }]
}
```

Leaving out the `thinking` field also works, because adaptive thinking is the default on Claude Haiku 5.5.